A language-tutoring startup is cleaning up after an experiment, and a developer needs to replace a Claude resource that she manages with Terraform. The resource is guarded against deletion. She planned one commit that would drop the guard and swap the resource together.

The Anthropic Terraform provider needs these as separate steps. A protected resource is one whose `deletion_protection` argument is on, and turning that protection off requires an apply of its own. The order is:

1. Set `deletion_protection = false` on the resource, and apply that change with nothing else.
2. Destroy or replace the resource.
3. If it was a replacement, set `deletion_protection = true` again and apply, so that the new resource is protected.

Her single commit therefore becomes three applies. A plain destroy ends after the second step.